When the security work is for a customer rather than for your own organization, an ordinary Cyber Verification Program (CVP) approval isn't enough. The same holds when customers use a product you provide. Suppose a firm approved to test its own systems with Claude now wants to do security work for paying clients: it needs an additional approval, layered on top of its internal-use approval. Anthropic's name for this customer-facing category in CVP is external use.